**Q: I assumed Claude Code subagents can't carry anything over from one session to the next. Is there any way around that?**

There is. The optional `memory` field in a subagent's frontmatter gives it persistent memory, which enables learning across sessions. Its value names the scope of that memory, and you have three to choose from: `user`, `project`, or `local`.

```markdown
---
name: code-reviewer
description: Reviews code for quality and best practices
memory: project
---

You are a code reviewer.
```

Here the `code-reviewer` subagent gets the `project` scope. Swap in `user` or `local` on the same line to pick one of the other two.